**Getting fresh contents after an MCP resource changes**

Once a Model Context Protocol (MCP) server announces a change with `notifications/resources/updated`, the client fetches the new contents by calling `resources/read` a second time. That announcement follows an earlier `subscriptions/listen` request with `resourceSubscriptions`, which the server answered with `notifications/subscriptions/acknowledged`. Before subscribing, the client had found what was on offer through `resources/list` for resources and `resources/templates/list` for templates, then read contents with a first `resources/read`. Discovery, access, subscription and update together make up the resources message flow of specification version 2026-07-28.